**Using Git for Windows' SSH client with Claude Desktop**

An organization with a third-party Claude Desktop deployment on Windows can point the app at the `ssh.exe` from Git for Windows, or at a different OpenSSH 8.5 or newer under Program Files. Support for these clients came in v3.6556.1 (2026-10-22) through the beta key `sshClientPath`. Setting it alone is not enough, because `sshTransport` must have the value `system-openssh` as well. Both values must come from device management or from the bootstrap server it names.